**Comparison: bundling a template versus bundling a script**

Every custom Claude Code skill under `.claude/skills/` needs a `SKILL.md` with its main instructions. The directory may also hold a template to apply (such as `template.yaml`), a `scripts/` folder of scripts to run (such as `validate.sh`) and an `examples/` folder of reference examples. Two sample skills in the claude-automation-recommender skills reference, from the claude-code-setup plugin, show the first two options.

| | api-doc | create-migration |
|---|---|---|
| Bundled file | `openapi-template.yaml` | `scripts/validate-migration.sh` |
| Use of the file | Structure to fill in | Script to run |
| `$ARGUMENTS` carries | The endpoint to document | What the migration is for |
| `disable-model-invocation` | Not set | `true` |
| `allowed-tools` | Not set | `Read, Write, Bash` |
| Final step | Output the completed YAML | Report any issues found |

With api-doc, Claude is instructed to read the endpoint code, extract its path, method, parameters and request/response schemas, and fill the linked template with actual values.

With create-migration, Claude is instructed to generate a migration file in `migrations/` with a timestamp prefix, include up and down functions, and then run the bundled validator. That script checks migration syntax through Prisma:

```bash
#!/bin/bash
# Validate migration syntax
npx prisma validate 2>&1 || echo "Validation failed"
```

The template in api-doc gives the output its structure, while the script in create-migration runs after the migration file has been generated.